Site managers at a solar installer never use the same word twice. One uploads "the spreadsheet", another mentions "that Excel file", and a third just types `output_q3.xlsx`. The developer needs Claude to reach for the same analysis instructions each time.

With an Agent Skill, selection depends on the `description` field in `SKILL.md`, which should be specific and include key terms. Anthropic's example for an Excel Analysis Skill is a close match:

```yaml
description: Analyze Excel spreadsheets, create pivot tables, generate charts. Use when analyzing Excel files, spreadsheets, tabular data, or .xlsx files.
```

The first sentence lists three capabilities: analysis, pivot tables and charts. The second lists four trigger terms, and the last of them is the file extension `.xlsx`. Together they cover all three managers' phrasing, including the one who gave only a filename.